**Briefing: JQL clauses and functions by topic**

JQL is Jira's issue search language. A clause names what a query tests, and a function is a call written with parentheses, such as `now()`. This briefing sorts by topic the clauses and functions listed by the jira-api skill in anthropics/claude-tag-plugins.

**People.** The clauses are `assignee`, `reporter`, `creator`, `watchers` and `votes`. The user-related functions are `currentUser()` and `membersOf("group")`.

**Time.** Five clauses concern dates: `created`, `updated`, `resolved`, `due` and `lastViewed`. Available functions are `now()`, `startOfDay()`, `endOfDay()`, `startOfWeek()`, `startOfMonth()`, `startOfYear()`, `currentLogin()` and `lastLogin()`.

**Planning.** Queries can test `sprint`, `epic` (or `"Epic Link"`) and `parent`. Related functions are `openSprints()`, `closedSprints()`, `futureSprints()` and `parentEpic("PROJ-1")`.

**Releases.** The version clauses are `fixVersion` and `affectedVersion`, and the version functions are `latestReleasedVersion("PROJ")`, `earliestUnreleasedVersion("PROJ")` and `unreleasedVersions()`.

**Issue identity.** `key` and `id` are the clauses. The issue functions are `linkedIssues("PROJ-1")`, `issueHistory()`, `watchedIssues()` and `votedIssues()`.

**Classification and state.** This group holds `project`, `issuetype`, `status`, `statusCategory`, `priority`, `resolution`, `labels` and `component`.

**Words.** Text can be searched through `summary`, `description` and `comment`, and `text` is the full-text clause.

The arguments `PROJ` and `PROJ-1` are placeholders for a project key and an issue key. Two short queries that pair a clause with a function:

```
assignee IN membersOf("group")
fixVersion IN unreleasedVersions()
```